Anthropic's first-party inference service and third-party cloud providers are two ways to run Claude inference, and they share one property: non-determinism. The term means that identical inputs might produce different outputs across API calls. Switching from the first-party service to a cloud provider does not remove it, and neither does switching back. Setting temperature, the parameter that controls randomness in a model's predictions, to 0 also leaves results short of fully deterministic on both.